Changed sessions are part of what the daily risk detection check reviews in self-hosted Claude Managed Agents. The check is not limited to sessions that are brand new. Its starting point is the last check, and it takes in both sessions created since then and sessions altered since then. Every such review is a Claude Haiku 5.5 call billed by the server's inference provider.